**Fairly new to Rust here. An example for Claude has `JsonSchema` in a derive line, and I can't tell where it comes from. Is it part of serde?**

It isn't. `JsonSchema` belongs to the `schemars` crate, while `serde` provides `Deserialize`. Typed structured outputs in the Claude Rust SDK need both derives on your output type. One command adds the crates together with their features:

```bash
cargo add anthropic schemars serde --features anthropic/schemars,serde/derive
```

The command turns on the `schemars` feature of the `anthropic` crate and the `derive` feature of `serde`. Then import each name from its own crate:

```rust
use schemars::JsonSchema;
use serde::Deserialize;

#[derive(Debug, Deserialize, JsonSchema)]
struct ContactInfo {
    name: String,
    email: String,
}
```

The struct is now ready to be named in `client.messages().parse::<ContactInfo>(params)`.